After a covered company reports earnings, the analyst's morning note needs a quick reaction in three pieces. One compares Consensus with Actual and marks Beat/Miss for Revenue, EPS (earnings per share), a key metric and Guidance. Another, "Our Take", spends 2-3 sentences on whether this is good or bad for the stock and whether the thesis changes. The last, "Action", covers maintaining, upgrading or downgrading the rating and adjusting the price target. Claude is given this structure in Step 3, Quick Takes on Earnings, of the morning-note skill in anthropics/financial-services.